Scores of 86.6% and 88.9%, at $0.84 USD and $1.34 USD per attempt respectively, came out of Anthropic's internal agentic-coding benchmark with both models set to `medium` effort. The lower score and price belong to Claude Opus 5.5, whose default level is `medium`. The higher score and price, which rest on a single run, belong to Claude Fable 5.2.